# Questions and answers: store-specific secret manager settings

These answers concern the `secret_store` settings of a self-hosted Claude Managed Agents server, which select and configure the external manager that holds vault credentials.

**I chose a cloud secret manager. What tells the server where the secrets live?**
One required setting per cloud does. `aws_secrets_manager` needs `secret_store.region` (`CMA_SECRET_STORE__REGION`). `gcp_secret_manager` needs `secret_store.project` (`CMA_SECRET_STORE__PROJECT`), which takes the Google Cloud project's ID. `azure_key_vault` needs `secret_store.vault_url` (`CMA_SECRET_STORE__VAULT_URL`), for example `https://my-vault.vault.azure.net`. Each belongs to its own store only.

**With `hashicorp_vault`, what is the minimum for Kubernetes login?**
Set `secret_store.kubernetes.role` (`CMA_SECRET_STORE__KUBERNETES__ROLE`) to the Vault role that the server logs in as, and bind that role to the server's service account.

**Which token does the server show Vault under that method?**
At each login it presents the service account token found at `secret_store.kubernetes.service_account_token_file`. The default path is `/var/run/secrets/kubernetes.io/serviceaccount/token`.

**What does AppRole login need?**
It needs two settings: `secret_store.approle.role_id` (`CMA_SECRET_STORE__APPROLE__ROLE_ID`), the role's ID, and `secret_store.approle.secret_id_file` (`CMA_SECRET_STORE__APPROLE__SECRET_ID_FILE`), the path of a file containing the role's `secret_id`.

**Our Vault mounts its login method at a custom path. Is that supported?**
Yes. `secret_store.kubernetes.mount_path` defaults to `kubernetes` and `secret_store.approle.mount_path` defaults to `approle`, and either can be changed. These locate the login method. The KV version 2 secrets engine has a separate setting, `secret_store.mount`.

**Can I configure both Kubernetes and AppRole login?**
No. The server needs exactly one login method.

**Should I use the environment variables or the file?**
The server reads its settings from one YAML file and its credentials from its environment. On the Docker Compose stack, don't set a variable for a setting that belongs in the file unless the setup instructions say to.